# The SDK boundary: where `httpx` ends and `httpx2` begins in the `anthropic` Python SDK 1.x

From version 1.x, the `anthropic` Python SDK sends its HTTP traffic through `httpx2`. This library is the maintained fork of `httpx` and is API-compatible with it, offering the same classes with the same behaviour. An upgrade therefore turns on one question: does an `httpx` object cross the SDK boundary, either handed to the SDK or received from it?

Plain values involve no such object. A constructor like this one is identical on 0.x and 1.x:

```python
from anthropic import Anthropic

client = Anthropic(timeout=30.0, max_retries=3)
```

Objects are different. Anything in the following list that is passed to the SDK must come from `httpx2`: `Timeout`, `Limits`, the transports `HTTPTransport`, `AsyncHTTPTransport` and `MockTransport`, and a whole `Client` or `AsyncClient` supplied as `http_client=`. Passing an old-`httpx` client as `http_client=` raises `TypeError` when the SDK client is constructed.

The boundary also runs deeper than the outermost argument to `Anthropic(...)`. Middleware that the project wrote moves to `httpx2` too: a custom `BaseTransport` subclass, the inner `HTTPTransport()` that a wrapper delegates to, an `Auth` flow, and the annotations on `event_hooks` callables. If a wrapper still delegates to an old-`httpx` transport, the SDK receives `httpx.Response` objects from it.

Some modules can avoid the question entirely. The SDK re-exports `anthropic.Timeout`, `anthropic.DefaultHttpxClient`, `anthropic.DefaultAsyncHttpxClient` and `anthropic.DefaultAioHttpClient`, which did not change in 1.x and are already built on `httpx2`. Where these names cover everything a module needs, prefer them and delete the HTTP library import.